**Hooks still run after you disabled them in Claude Code user settings**

You turned hooks off in your user settings, yet they keep firing in one project. A possible reason is that the project's `.claude/settings.json` sets the same key to `false`, and that value wins over your `true`. Claude Code doesn't disable hooks just because some file asks for it. It applies settings precedence first and acts on whichever value remains. The key to look for in both files is `disableAllHooks`.